A travel agency's Go service asks Claude to write month-long itineraries. The developer raised `MaxTokens` to leave room, and now some calls made from the office network hang and end with no answer.

A likely culprit is an idle connection. Some networks drop connections that stay quiet for a certain period, and the request can then fail or time out without any response from Anthropic. A large `MaxTokens` value on a non-streaming call is the combination to avoid with the Anthropic Go SDK.

Longer-running requests fit the streaming Messages API. In Go, this means calling `client.Messages.NewStreaming()` in place of `client.Messages.New()` for the itinerary job. Extending the wait with `option.WithRequestTimeout()` doesn't address this symptom, since an idle connection can still drop regardless of how long the client is prepared to wait.